# Runbook: offboarding a customer who pays through Linked billing

Use this when a customer's contract ends. It applies to Linked billing, the beta Claude Platform OAuth feature that charges Claude API requests to a customer's own Claude organization.

**1. Know what is being ended.** The connection ties the customer's Claude organization to their user profile, the record in our organization that represents them. It belongs to their organization. A departure of the person who originally approved our app doesn't end it, so staff turnover on their side is no substitute for offboarding.

**2. Check the current state.** The customer may already have unlinked our app. Anthropic doesn't tell us when that happens, so verify whether the customer is still linked.

**3. End the connection.** We have two usual routes:
- An Admin of our organization unlinks the customer in the Claude Console.
- Our back end ends the connection through the API.

**4. Expect refusals on leftover traffic.** After the connection ends, any request still marked as customer-paid is refused by the Claude API. The charge never falls back to us. The same refusal occurs when a spend cap or spend limit is reached, or when no credit on the customer's account can pay.

**5. Decide on a grace period.** A refused request can be sent again as one that we pay for. If Anthropic has limited our organization to billing customers, this option is closed.

**6. Account for traffic that was always ours.** Some requests could never be billed to a customer: those to endpoints that can't bill one, such as Message Batches, and those for organizations that can't be billed this way. We served them as developer-paid requests, so they must be stopped separately.